**Q: Zoom App, camera overlay. What goes in the SDK config call?**

The camera mode quick start in the Zoom plugin (Anthropic's knowledge-work-plugins repository) imports `zoomSdk` from `@zoom/appssdk` and calls `zoomSdk.config()` with `version: '0.16'` and twelve capabilities. Camera mode is the Layers API mode that overlays content on the user's own camera video. The listed capabilities cover reading the running context, starting and closing the rendering context, drawing and clearing participants, images and webviews, messaging, and the `onRenderedAppOpened` event.

```javascript
import zoomSdk from '@zoom/appssdk';

const config = await zoomSdk.config({
  capabilities: [
    'getRunningContext',
    'runRenderingContext', 'closeRenderingContext',
    'drawParticipant', 'clearParticipant',
    'drawImage', 'clearImage',
    'drawWebView', 'clearWebView',
    'postMessage', 'onMessage',
    'onRenderedAppOpened'
  ],
  version: '0.16'
});
```